`POST /v1/sessions` cannot be the first call an application makes to run work on Claude Managed Agents (beta). It starts a session, meaning one run, and every session references a `/v1/agents` object that already exists. The order and frequency are fixed:

```
POST /v1/agents      # once; store the ID
POST /v1/sessions    # every run; reference the stored ID
```

The agent holds the saved configuration and is reused by all later runs.